**Gateway log line for a Claude Tag escalation**

The line from your gateway's log is the evidence to attach when you escalate a gateway connection problem to your Anthropic account team. A gateway is one of four connection types in Claude Tag's federated agent access, alongside an AWS role, a Google Cloud identity, and an authorization server. Send the log line with your organization name, the channel, the time and time zone of the failing request, and Claude's error text. Never send the token itself.